Get Tunnel Certificate, the deprecated Claude Admin API endpoint that retrieves one certificate registered on an MCP tunnel, has not stopped working yet. Existing integrations can continue to call it with the `mcp-tunnels-2026-05-19` value in the `anthropic-beta` header and the `org:manage_tunnels` scope. That support lasts only for the migration window, after which the endpoint will be removed. Its replacement is `/v1/tunnels` on the Claude API.